**Q: New to this. What is Biomni, and why does it come up in discussions of AI agents?**

Biomni is a platform developed at Stanford that automates literature reviews, bioinformatics analysis and the design of experimental protocols. Anthropic featured it in "Building AI agents for startups" on November 3, 2025, saying it compressed scientific research analysis from three weeks to 35 minutes, 800x faster, while maintaining human-level performance on biomedical benchmarks. The article said its cloning experiments were validated as equivalent to the work of an expert with 5+ years of experience, and that researchers who once spent 80% of their time on repetitive tasks could now pursue several research threads at once.